**Steadybit connector: discovery and reliability tools**

The Steadybit connector, which connects Claude to a user's tenant on the Steadybit reliability and chaos engineering platform, includes eight tools for discovery and reliability insight:

```
get_action
get_service
get_service_risk_report
get_reliability_advice
get_target
get_target_stats
list_environments
list_teams
```

Targets in Steadybit are hosts, containers, Kubernetes workloads and cloud resources, and two of the tools carry that term in their names.